Lena's travel-research agent rebuilds its message history by hand after each Claude API response, copying over text and tool calls. After she enabled automatic summarizing, a new kind of block appeared in a response, and she wonders whether to keep it and whether to delete the old turns herself.

That block is the `compaction` content block, which holds the summary produced when the `compact_20260112` context edit (beta `compact-2026-01-12`) fires. The client serializes it back into the conversation. In Python, with `block` being the compaction block from the response, the shape is:

```python
{"type": "compaction", "content": block.content}
```

On the next request, the API drops everything that comes before this block, so Lena does not need her own code to cut the old turns. The agent continues from the summary, and exact wording or specific numbers from earlier turns may no longer be available to it.